**Q: Something's off with the hooks in a Claude Code plugin I installed, and I don't know where to start looking. Would a problem always be listed in the Errors tab?**

Not always. Problems with a plugin's hooks surface in three ways, and only the first one appears there:

* **Load failure**: the **Errors** tab of the `/plugin` panel reports that the hooks couldn't be loaded, with a message such as `Couldn't load hooks from <path>`.
* **Trouble at run time**: the hooks load, but the transcript shows `<hook name> hook failed` notices or a blocking error when a hook stops an action.
* **Silence**: a hook loads without any error and simply doesn't fire.

Check the **Errors** tab first and then the transcript. If neither shows anything, you're likely in the third case.